# Architecture review: browser automation with Claude Managed Agents or the Messages API

**Proposal.** A team wants an agent that fills in web forms and keeps notes between steps. The draft plan attaches `browser_toolset_20260801` to an agent in Claude Managed Agents.

**Blocking issue.** That combination isn't offered. `browser_toolset_20260801` and `computer_toolset_20260801` are Messages API tools, and they aren't currently available as agent tools in Claude Managed Agents. Managed Agents has its own built-in agent toolset, MCP toolsets and custom tools.

**What the Messages API route involves.** Browser use and computer use are client toolsets. Adding one means a single entry in `tools`, identified by its dated `type` and carrying no `name`. The entry brings a fixed list of member tools whose names, descriptions and input schemas come from Anthropic. The list grows only when a new dated `type` is released. `configs`, `cache_control` and `allowed_callers` may be added, with `cache_control` on the entry only and `["direct"]` as the sole accepted `allowed_callers` value. The team's application must run every call.

**Companion tools.** Other Anthropic-defined client tools can sit in the same `tools` array: memory (`memory_20250818`), bash (`bash_20250124`), the text editor (`text_editor_20250728` or `text_editor_20250124`) and wait (`wait_20261101`, part of async tools). Like browser use, they need no beta header and are executed by the application. Supported models vary by tool, so each needs a check against the chosen model.

**Decision.** Build on the Messages API, where the browser toolset is available, and plan for the work of executing its calls.